**Adding `anthropics/claude-code-base-action@beta` to a workflow**

`anthropics/claude-code-base-action@beta` is the `uses:` reference that adds the Claude Code Base Action as a step in a GitHub Actions workflow. The task goes either directly into the `prompt` input or into a file whose path is given as `prompt_file`. API key authentication reads the key from a secret through `anthropic_api_key`.

```yaml
- name: Run Claude Code with direct prompt
  uses: anthropics/claude-code-base-action@beta
  with:
    prompt: "Your prompt here"
    claude_args: '--allowedTools "Bash(git:*),Read,Glob,Grep"'
    anthropic_api_key: ${{ secrets.ANTHROPIC_API_KEY }}
```